The `tabular-review` skill in Anthropic's `corporate-legal` plugin assigns a type to every column of its review table, and the type constrains the format of the answer. There are seven types: `verbatim`, `classify`, `date`, `duration`, `currency`, `number` and `free`. The skill's reasoning is that a column should mean the same thing in row 1 as in row 200, and it sums this up as "Free text drifts. Types hold."